**Q: Claude Code printed "changed while it was read" next to a file name. Do I have to restart everything?**

Only in some cases, so look at what printed the message. If `<file>: changed while it was read` came from the plugin validation command, simply run that command again:

```bash
claude plugin validate
```

If the message appeared anywhere other than the output of `claude plugin validate`, restart the Claude Code session.